**Q: Eric Wendelin was the speaker for the Netflix talk at Code with Claude, right? What was it supposed to cover?**

Yes, Eric Wendelin was the listed speaker for the Code with Claude session "The AI-native engineer: How Netflix moves engineers up the Claude Code maturity ladder." Its description promised a walk through three things. The first was the proficiencies and skills in Netflix's maturity model, which Netflix uses to scale Claude Code across 3,000+ developers and which separates "uses AI" from "productively changes how software gets built." The second was the infrastructure for measuring those proficiencies and skills. The third was the lessons from the effort, which the description phrased as "what we learned along the way."